**`/cd`, Change folder… and `/add-dir` in SSH and WSL Code sessions**

`/cd` and Change folder… move a Code session to another folder, provided the session has no worktree. Claude Desktop v19.39161.1 (2026-12-17) brought both to SSH sessions and WSL sessions. The release also let users in those two kinds of session answer questions that MCP servers ask them. For WSL sessions, it further added Add folder and the `/add-dir` command.